A volunteer keeps a widely used networking package alive in her evenings, with no budget for security audits. She asks what an AI company does for people in her position. Anthropic's cybersecurity solutions page starts from her circumstances: "The internet runs on critical software maintained by people with limited resources." For that reason, Anthropic says it supports open-source security in three ways. It extends access to capable models. It funds the foundations behind this critical software. And it discloses vulnerabilities responsibly when Claude finds them. The first bears on the tools a maintainer can use, and the third on how flaws that Claude discovers are reported. Supporting open-source security is one of three parts of Anthropic's stated commitment to cyberdefense.